A developer at a chess club builds an embedded video room for members' lessons. The club secretary asks him to remove the feature that lets participants file a report, and wonders what else is switched off unless someone asks for it.

In the Zoom Meeting SDK Web Client View, which renders the full-page Zoom meeting through `ZoomMtg`, three feature toggles of `ZoomMtg.init()` default to `false`, according to the Zoom plugin's Client View skill. `isSupportSimulive` enables Simulive, `disableVoIP` disables VoIP, and `disableReport` disables the report feature.

The wording matters: `false` on `isSupportSimulive` leaves Simulive off, while `false` on the two `disable` options leaves VoIP and reporting in place. To drop the report feature, he passes `true`:

```javascript
ZoomMtg.init({
  leaveUrl: '/meeting-ended',
  disableReport: true
});
```